Compliance Access Keys and Console Admin API keys are the pair of key types that the Compliance API uses. The first type comes from claude.ai, where a primary owner or an organization owner creates it. The second comes from the Claude Console, where an organization admin creates it. An organization picks between the two according to which Claude product it uses.